A bare score from an eval of a Claude-powered app gives no hint of how much of it is noise. For that reason, the last line printed by a run should pair the headline score with a confidence interval. The program that prints this summary is the eval runner, a script or test file that first loads the inputs, passes each through the app, grades what comes back, and saves every case's result on disk.